**We already set chatSessionRetentionDays for Claude Desktop on Google Cloud. Anything else to configure now that chat and Cowork are merged?**

Anthropic advises setting `coworkSessionRetentionDays` too. The advice applies to any admin who set `chatSessionRetentionDays`, and it comes with the change that made unified Claude on by default in current versions of Claude Desktop through Amazon Bedrock, Google Cloud, and Microsoft Foundry. Unified Claude combines chat and Claude Cowork in one message box, and on a device that can run Cowork a message starts a Cowork session instead of a chat. Anthropic's Claude changelog states it this way: "If you set chatSessionRetentionDays, set coworkSessionRetentionDays too."